Before talks with a possible partner, a business development manager asks the in-house lawyer for a confidentiality agreement. The same week another company sends over its own form, so the lawyer needs different replies for related requests.

The legal-response skill in Anthropic's Legal Productivity Plugin, part of the knowledge-work-plugins repository, handles these through `/legal-response nda`. It covers four kinds of response about an NDA (non-disclosure agreement): sending the organization's standard form NDA, accepting a counterparty's NDA with markup, declining an NDA request with explanation, and NDA renewal or extension.

The manager's request fits the first kind, and the incoming form may fit the second or third. An NDA template should include the purpose of the NDA, a summary of standard terms, execution instructions and timeline expectations. The skill presents the draft for review before sending, and it does not provide legal advice.